**Starting a multiagent session with a roster of one**

In Claude Managed Agents (beta), a coordinator agent can delegate work to other agents inside a single session. The agents it may call on are listed in its roster, which lives in the `multiagent` block of the agent's configuration. The smallest roster that does useful work has a single entry, `{"type": "self"}`, which refers to the agent itself. Begin there, and bring in cheaper workers afterward.

A self entry lets the coordinator hand self-contained sub-tasks to copies of itself and then merge what they report. Every copy runs with the coordinator's model, system prompt and tools. The one thing a copy lacks is the ability to delegate further, so delegation stops one level below the coordinator.

In the Python SDK, the block is passed to `client.beta.agents.create(...)` with the usual `name`, `description`, `model`, `system` and `tools` arguments:

```python
agent = client.beta.agents.create(
    name="Research assistant",
    description="Researches a question end to end. A copy can be spawned to own one well-scoped sub-question.",
    model="claude-opus-5-6",
    system="You are a research assistant. When a request splits into independent sub-questions, delegate each to a copy of yourself, one self-contained task per copy, then verify and combine their reports. When a request needs dozens of sources read, start a workflow run that reads them in parallel and combines the findings.",
    tools=[{"type": "agent_toolset_20260401",
            "default_config": {"permission_policy": {"type": "auto"}},
            "configs": [{"name": n, "enabled": True} for n in ("web_fetch", "web_search")]}],
    multiagent={"type": "multiagent_20261001",
                "subagents": {"type": "enabled", "predefined_agents": [{"type": "self"}]},
                "workflows": {"type": "enabled"}},
)
```

The `system` prompt supplies the delegation policy. Here it says to split a request into independent sub-questions, give each copy exactly one self-contained task, and check the reports before combining them. The SDK sets the `managed-agents-2026-04-01` beta header on this call automatically.